**Q: What happens at the end of a matter intake in the litigation-legal plugin? Does it tell me what to do next?**

It offers options and leaves the choice to the lawyer. The `/matter-intake` skill in Anthropic's claude-for-legal repository tells Claude to close with the next-steps decision tree defined in the `## Outputs` section of the plugin's CLAUDE.md file. That tree has five default branches: draft the X, escalate, get more facts, watch and wait, and something else. The skill treats these as a starting point rather than a lock-in, and directs Claude to customize the options to what the intake just produced. In the skill's words, "The tree is the output; the lawyer picks."